**How to continue a paused turn with the code execution tool (Claude API)**

Long-running work with the code execution tool can end with the stop reason `pause_turn`. It signals that the API paused the turn, and Claude can pick up where it stopped.

1. Check the stop reason of each response for `pause_turn`.
2. Send a follow-up request that passes the paused response back unchanged.
3. In that same request, put the response's container ID in the top-level `container` parameter. The ID is the `id` field of the response's `container` object, which is `response1.container.id` in the Python SDK for a response stored as `response1`.

Step 3 protects the work already done. A continuation without the ID runs in a new container, and the files Claude made earlier in the turn are lost.

The step relies on ordinary container reuse: supplying an earlier response's container ID keeps created files available across API requests. With `code_execution_20260120` or a later version together with programmatic tool calling, Python interpreter state carries over too. Claude Haiku 4.5 is an exception, because REPL state persistence and programmatic tool calling aren't available on it.

A short delay before continuing doesn't end the container. After roughly 5 minutes idle it is checkpointed, and a request bearing its ID restores it, provided that request arrives within 30 days of the container's creation. The `expires_at` timestamp beside the ID is a shorter rolling value, so it doesn't tell you when those 30 days end.